**Marketing person here, not an engineer. Could the Claude for commerce merchant agent rough out our spring campaign and suggest discounts that don't wreck margins?**

Both are things it does. The merchant agent in the open-source Claude for commerce blueprint drafts campaigns with audiences, placements, and budget. It recommends price changes and promotions within your store's guardrails, and shows a margin preview so you can see the effect before deciding. If the featured products need better pages, it can improve listing content and fix catalog data, working from material that the operator supplies. Each of these writes is staged, and it applies only after a person approves it outside the conversation.